Planners, finance teams and executives are the three audiences for whom optimization model outputs can be turned into decision-ready formats, according to a supply chain listing on the Claude Marketplace. That listing, for Optilogic, also claims comparison of multiple scenarios and at-scale sensitivity analysis, where output and critical insights are auto-generated.